Making a new persistent memory container and taking inventory of the existing ones are done at the same URL in Claude Managed Agents (beta). For the inventory, a `GET` accepts `include_archived` for archived stores and the creation-time bounds `created_at_gte` and `created_at_lte`. For a new container, a `POST` accepts `name`, `description` and `metadata`. These containers are memory stores, the URL is `/v1/memory_stores`, and the operations are ListMemoryStores and CreateMemoryStore respectively.